**Which environment variables does a macOS Zoom Video SDK app need, according to the Zoom plugin for Claude?**

The partner-built Zoom plugin in the GitHub repository anthropics/knowledge-work-plugins includes a Video SDK skill, and its macOS environment variables reference lists five variables in its table. Three are marked as required:

- `ZOOM_VIDEO_SDK_KEY`
- `ZOOM_VIDEO_SDK_SECRET`, which is required on the server only
- `VIDEO_SDK_TOKEN_ENDPOINT`

The other two are marked as runtime values:

- `VIDEO_SDK_SESSION_NAME`
- `VIDEO_SDK_USER_NAME`

The required group covers the app's credentials and the URL where the desktop app fetches its token. The runtime pair identifies the session and sets the display name shown in it.